**Q: How would I give contractors a single model and no web tools on the Claude apps gateway, while everyone else gets more?**

Put the specific group first in `managed.policies` and the catch-all last:

```yaml
managed:
  policies:
    - match: { groups: [eng-contractors] }
      cli:
        availableModels: [claude-sonnet-4-6]
        permissions: { deny: ["WebFetch", "WebSearch"] }
    - match: {}
      cli:
        availableModels: [claude-opus-4-8, claude-sonnet-4-6, claude-haiku-4-5]
        enforceAvailableModels: true
```

Members of `eng-contractors` are limited to `claude-sonnet-4-6` and lose `WebFetch` and `WebSearch`. The `match: {}` entry matches everyone who authenticated and holds the organization's model list.

`enforceAvailableModels: true` makes the Default option in Claude Code's `/model` resolve inside each policy's own list. You write it once in the catch-all of `gateway.yaml`, and the contractor policy inherits it.